Client-side fallback, the beta Claude SDK middleware that retries refusals on other models, works with streaming. It adds the fallback model's events to the stream that is already open, and the serving model is read from the final message. Some refusals aren't retried in a stream, so the stop reason still needs a check. This Python example also passes `state`, the per-conversation object recording which model took over.

```python
from anthropic import Anthropic, BetaFallbackState, BetaRefusalFallbackMiddleware

client = Anthropic(
    middleware=[BetaRefusalFallbackMiddleware([{"model": "claude-opus-4-8"}])],
)
state = BetaFallbackState()

with (
    state,
    client.beta.messages.stream(
        model="claude-opus-5-5",
        max_tokens=1024,
        messages=[{"role": "user", "content": "How do I prevent buffer overflows in C?"}],
    ) as stream,
):
    for text in stream.text_stream:
        print(text, end="", flush=True)
    response = stream.get_final_message()
print("\nServed by", response.model)
```